A logistics company runs a nightly script that configures how Claude behaves in each warehouse's Slack channel. The person who generated the script's credential is leaving next month, and the platform team worries that the job will start failing on the day that account disappears.

The departure alone will not break the job. The script calls the Claude Tag API, a beta for Claude Enterprise organizations that changes and audits the settings of Claude Tag, which is Claude working as a teammate in Slack. It authenticates with an Enterprise Admin API key. Such a key is the organization's property, not the property of whoever created it, and it continues to work after its creator has left. The warehouse script can therefore keep reading the same key from `ANTHROPIC_API_KEY`. The team should also note the other side of this behavior: anyone else holding a copy of the key still holds a working credential.